A hiking-route planner on Claude Mythos 5.2 gets 400s right after it condenses a long chat. The request it builds holds a summary, the last four turns verbatim, and the new question.

Those four turns are the trouble. Preserved thinking ties each `thinking` block to the messages before it, and the kept blocks were produced with the full history present. Swapping in a background summary later fails the same way.

Simple compaction is one replacement: send the summary plus the new turn and replay nothing older, so no stale thinking is resent. Server-side compaction or context editing is another, where the product can use them. The check compares the conversation as sent, so the API's own threshold compaction and context editing never count as edits. Replacing is optional: the scheme can stay if thinking is stripped from retained turns or `drop_block` is sent.